**Which named paths does the Claude Security plugin's `ci-review` skill set up, and can they be rewritten or shortened?**

The `ci-review` skill, found at `plugins/claude-security/skills/ci-review/SKILL.md` in the anthropics/claude-plugins-official repository, defines four named paths: SCRIPTS, REPORT SPEC, PATCH SPEC and PATCH REVIEW BRIEF. They appear under the heading "Environment and Paths (substituted at invocation, use verbatim)". The values are filled in when the skill is invoked, and the skill says to use them exactly as given, so they should not be rewritten. Each of the four sits under `${CLAUDE_PLUGIN_ROOT}`:

```
${CLAUDE_PLUGIN_ROOT}/scripts
${CLAUDE_PLUGIN_ROOT}/skills/claude-security/specs/report-spec.md
${CLAUDE_PLUGIN_ROOT}/skills/claude-security/specs/patch-spec.md
${CLAUDE_PLUGIN_ROOT}/skills/claude-security/specs/patch-review-brief.md
```